**One of our end users submitted their identity check, but their Claude API user profile says `restricted` rather than `pending`. How does Anthropic pick the status?**

The `enforcement_status` on a beta user profile comes from the first rule that applies, in this order:

1. `banned` while any open enforcement action is a `ban`.
2. `pending` while a restriction that an identity check can clear is open, the end user has submitted that check, Anthropic's review has not ended, and no open action has the `reason` `account_compromise`.
3. `restricted` while any action is open.
4. `unrestricted` while none is open.

Your user failed one of the `pending` conditions. For example, an open action with reason `account_compromise` rules out `pending`, as does a review that has already ended. The field is absent under `user-profiles-2026-09-04` and earlier beta headers.